**Why `Cmd+Esc` has no effect in Claude Code for VS Code on a Mac**

You press `Cmd+Esc` in VS Code with the Claude Code extension installed and nothing happens. On a Mac running macOS Tahoe or a later release, the key combination is stopped before it reaches the editor, because the operating system assigns it to one of its own features by default. That feature is Game Overlay. Its checkbox sits under **System Settings > Keyboard > Keyboard Shortcuts > Game Controllers**, and clearing **Game Overlay** there frees `Cmd+Esc`.